An ed-tech integrator is drawing up a list of every lookup a math lesson adaptation might trigger, so his team can recognize each one in testing.

The Mathematics sequence of Anthropic's `k12-lesson-differentiation` skill (repository anthropics/k12-teacher-skills) lists six Learning Commons Knowledge Graph tools:

- `find_standard_statement` resolves the standard.
- `find_standards_progression_from_standard` gives the prerequisite and forward standards.
- `find_misconceptions_for_standard` returns misconceptions.
- `find_learning_components_from_standard` returns sub-skill descriptions.
- `find_curriculum_lessons` finds a named Illustrative Mathematics lesson.
- `find_materials_for_lesson` fetches that lesson's materials.

The skill uses these tools only when the Knowledge Graph connector is available. The last two run only when Illustrative Mathematics is the confirmed curriculum and the teacher named the lesson rather than uploading or linking it.